An observatory's night-planning tool asks Claude which targets suit the forecast. For a diagnostics panel, its developer wants the HTTP status text and a response header, but the message object from the Anthropic TypeScript SDK holds only parsed data.

Most methods in that SDK return an `APIPromise`, a promise with two extra methods for this need: `.asResponse()` and `.withResponse()`. Each gives access to the raw `Response` object from `fetch()`.

```typescript
const client = new Anthropic();

const response = await client.messages
  .create({
    max_tokens: 1024,
    messages: [{ role: "user", content: "Suggest three targets for a clear winter night." }],
    model: "claude-opus-5-6"
  })
  .asResponse();
console.log(response.statusText);
console.log(response.headers.get("X-My-Header"));
```

`.withResponse()` returns the parsed data alongside that `Response`. The panel can't use either method to display failed calls directly. When the Claude API answers with an error status, both throw an `APIError`, so failures need a `catch` block.